**Q: I call Claude through Amazon Bedrock. Do the prompt caching length minimums apply to me as well?**

Each Claude model has a minimum cacheable prefix, the shortest prompt prefix that can be cached, such as 512 tokens for Claude Opus 5 or 4096 for Haiku 4.5. Those minimums hold on all platforms that offer the model.

As a Bedrock user you should still consult AWS's prompt caching documentation, which is where Anthropic points Bedrock customers for three things: the per-model minimums, the failure behavior, and the names of the usage fields. Look up those field names there before writing code that monitors caching, instead of assuming they match Claude API names like `cache_creation_input_tokens`.